`"enabled"` is the `thinking.type` value in the Claude Messages API that selects extended thinking, a deprecated mode in which Claude thinks against a token budget. The `budget_tokens` field is required with it. `display` is optional, as is `block_binding`, which needs the `thinking-binding-controls-2026-08-01` beta. On models that accept both `"adaptive"` and `"enabled"`, such as Claude Opus 4.6 and Claude Sonnet 4.6, use `"adaptive"`, which lets Claude determine whether and how much to think.